A developer of a data-migration tool wants her agent's slow database exports to outlast the normal tool time limit. She searches for a per-call switch that marks an export as long-running.

What she wants is an MCP Task, a call that an MCP server runs for longer than the usual time limit for an MCP tool. In Claude Managed Agents (beta, header `managed-agents-2026-04-01`), the MCP server determines which calls become MCP Tasks, so the choice is made on the server that offers the export tool.

Three conditions must hold:

- The session has async tools.
- The MCP server supports the MCP Tasks extension.
- The MCP server supports protocol version `2026-07-28`.

The MCP server is connected through the MCP connector, and vaults handle authentication. If she maintains the export server herself, that is where to decide which exports run as tasks.